For a car dealership's C# trade-in assistant, the developer wants an empty placeholder to appear as soon as the agent begins producing something, and then to fill with content as it is generated.

Claude Managed Agents (beta) supplies this through two preview events, sent on stream connections that opt in with `EventDeltas` (`event_deltas`). First comes `event_start`, which says that a previewed event has started generating and carries that event's `Type` and `ID` (`type` and `id` outside C# and Go). The app creates a placeholder stored under that ID.

Incremental content follows in `event_delta` events. Each names its previewed event in `EventID`, which selects the placeholder to extend. That field is `event_id` in general, `eventId` in Java and `eventID` in PHP. Both event types are stream-only and never persisted, so they cannot be read back from history.